**Accepting exactly two characters in a Ruby MCP tool**

Weather alerts in the Ruby weather server from the Model Context Protocol (MCP) tutorial are looked up by US state, using codes like NY and CA. To accept strings of exactly two characters, the schema sets both length limits to 2 and marks the property as mandatory. Clients see these constraints, and the Ruby MCP SDK (1.6.0 or higher) rejects a call that breaks them before the tool's code runs. The property is `state`, in the `input_schema` of the `get_alerts` tool.

```ruby
input_schema(
  properties: {
    state: { type: "string", minLength: 2, maxLength: 2,
             description: "Two-letter US state code (e.g. CA, NY)" }
  },
  required: ["state"]
)
```